**How Claude Tag treats a thread**

Claude Tag handles a thread as a single ongoing conversation. Every reply builds on the one before it, which means that follow-up questions can be brief. After getting a chart of a metric, for example, a person can ask for a different time period in a few words. The recommended practice that goes with this behavior is to give each task a thread of its own.